One parsing rule can't serve both a schema-constrained JSON answer and the input of a tool marked `strict: true` on the Claude API. The JSON answer is ready to parse only when the turn ended with `end_turn`, while the tool's input should be read only after `tool_use`. Values such as `max_tokens` or `refusal` warn that the schema might not have been met. The field that carries these values in structured outputs responses is `stop_reason`, read here in Python from a `client.messages.create` result:

```python
json_ready = response.stop_reason == "end_turn"
tool_input_ready = response.stop_reason == "tool_use"
```